**Pull request: switch the email sorter from Claude Haiku 4.5 to Claude Haiku 5.5**

**Why**

The sorter is high-volume classification, the kind of work Claude Haiku 5.5 is built for. The model came out on October 7, 2026, its status is Active (latest), and its retirement will come no sooner than October 7, 2027.

**What changed**

- The model ID on the Claude API is now `claude-haiku-5-5`.
- `temperature`, `top_p` and `top_k` are deleted from the request settings. All three are to be omitted when calling Claude Haiku 5.5, so none was kept with an adjusted value.
- The category instructions were reread against Anthropic's guide "Prompting Claude Haiku 5.5". It describes behavioral differences and prompting patterns particular to this model, so the old wording was not assumed to carry over.
- Token budgets were recounted. Claude Haiku 5.5 has the newer tokenizer shared with Claude 4.7 and later models, and the same text counts as approximately 30 percent more tokens than on Claude Haiku 4.5.

**Prompt caching**

Claude Haiku 5.5 needs a prompt of at least 512 tokens before caching applies. Counts below use the new tokenizer.

| Prompt | Tokens | Reaches 512? |
| :-- | :-- | :-- |
| Full category rules | 1,900 | Yes |
| Spam pre-check | 240 | No |

The caching setup stays on the first prompt and is removed from the second.

**For reviewers**

October 7, 2027 is the earliest possible retirement date, not a scheduled shutdown. This change adds a quarterly task to check Anthropic's model deprecations documentation, which tracks lifecycle status and retirement commitments for all Claude models, this one included.